Kofi looks after a Claude Console organization for a mobile games studio and wants directory groups to determine who is a Developer and who handles Billing. He wonders how many groups to build and whether their names must follow a pattern.

For group mappings, which work with Just-in-time (JIT) or SCIM provisioning in Claude and Claude Console, an admin creates one Identity Provider (IdP) group for each role to assign. Groups for each seat type are created as well, except on the single-seat Enterprise plan. Names carry no requirements, though including something like `anthropic-console-` or `anthropic-claude-` is recommended because it makes the groups easier to identify.

As he adds people to the groups, Kofi makes sure that at least one user, himself included, is in a group that will be mapped to Admin. In a Claude organization, that role is Owner.